A bootcamp student, Priya, is puzzled by her first Model Context Protocol (MCP) exercise. She requested a file that doesn't exist and got back `-32602`, labelled Invalid Params. Her request was well formed, so she suspects a bug in the server.

The server is behaving as MCP proposal SEP-2164, created on 2026-01-28, intended. `-32602` is the standard JSON-RPC code for invalid parameters. The URI, the address of the resource, is a value the client supplies, and a URI that matches no resource is semantically an invalid parameter. The choice also agreed with what the MCP TypeScript SDK was already doing when the proposal was written.

Priya can look at the error's `data` field, which SHOULD include the `uri` that was not found, and correct the address in her request. The current MCP specification is authoritative if anything has changed since.